**`self` copies and configuration overrides**

`self` is an entry type for the `predefined_agents` lists in Claude Managed Agents (beta). It lists the agent that owns the `multiagent` block, so copies of that agent can carry out the work:

```json
{ "type": "self" }
```

When a session is created with agent configuration overrides, those overrides cover both the agent that the session runs and these copies. Agents referenced by ID are unaffected and run with their own configuration. The entry is used with the `multiagent_20261001` type, which is absent from Amazon Bedrock.